Zero tools next to a connected status tells you that an MCP server launched fine in Claude Code yet sends back no list of tools. Begin by opening `/mcp` and selecting **Reconnect**. Should the number remain zero, the next evidence is the server's stderr, which you read in the debug log file `~/.claude/debug/<session-id>.txt` after running `claude --debug=mcp`.